When logging why a Claude Managed Agents (beta) workflow run failed, look one level down in the event that ends the run. Code that reads `error` directly off `workflow_run.status_ended` finds nothing, because that event carries no such top-level field. Runs whose result is `completed` or `stopped` have no error details at all. For a result of type `"error"`, the server supplies an error `type` and a brief `message` of its own wording, free of anything from the run and safe to write to logs. Both sit under `result.error`, as `result.error.type` and `result.error.message`.